**The `generate_embedding` helper**

`generate_embedding` is a Python helper from the Claude Academy course "Building with the Claude API" that creates a VoyageAI text embedding for one piece of text. Its defaults are `model="voyage-3-large"` and `input_type="query"`. It wraps the text in a list, passes it to `client.embed`, and returns `result.embeddings[0]`, a list of floating-point numbers.

```python
import voyageai

client = voyageai.Client()

def generate_embedding(text, model="voyage-3-large", input_type="query"):
    result = client.embed([text], model=model, input_type=input_type)
    return result.embeddings[0]
```

`VOYAGE_API_KEY` must be among your environment variables.